A team that wants its agent usage operated and billed by AWS, with requests signed by its own AWS credentials, can use Claude Managed Agents through Amazon Bedrock. In this arrangement the destination of every request is Amazon Bedrock. The availability of Claude Managed Agents on Bedrock is currently in beta.